**`ntn_` token failing against Notion MCP. Would storing it as `static_bearer` instead fix it?**

No. The credential type isn't the problem, the token is. A Notion `ntn_` integration token authenticates against Notion's REST API, and it will not work as a Claude Managed Agents vault credential for the Notion MCP server. The REST API and the MCP (Model Context Protocol) server use different auth systems.

Hosted MCP servers like `mcp.notion.com` typically require OAuth bearer tokens. Store an OAuth token for that server in the vault, with an `mcp_server_url` that matches the URL your agent declares. An `mcp_oauth` credential also gets its token auto-refreshed through the standard OAuth 2.0 `refresh_token` grant.